Prompt injection or another attack could, in theory, trick Claude into sending data to external servers when the code it runs has network access. Turning network access off lowers this risk by stopping that code from sending data out, although connectors and artifacts keep their ability to send data. The code in question runs in an isolated, sandboxed container apart from the user's own systems, the environment behind Claude's code execution and file creation.